**Three Parts of a Minutes Draft Compared**

When the board-minutes skill in Anthropic's corporate-legal plugin (GitHub repository anthropics/claude-for-legal) drafts board or committee minutes, its output has parts that the skill handles in different ways.

| Part | What it is | How the skill handles it |
|---|---|---|
| The minutes | A corporate record, not privileged | No work-product header on the minutes as circulated |
| Drafting notes, placeholder flags, review checklist | Work product | Work-product header prepended |
| Pre-adoption note | A warning against adopting the draft unreviewed | Added last, stripped before adoption |

The work-product header is the label placed above material treated as work product. Claude is directed to take it from `## Outputs` in `~/.claude/plugins/config/claude-for-legal/corporate-legal/CLAUDE.md`. Its text depends on the user's role, so the `## Who's using this` section of that file determines which version applies. The minutes go without the header because the skill does not regard them as privileged.

The review checklist, which sits under the header, is addressed to whoever verifies the draft before circulation. Among its items are checking that exhibits are numbered and referenced correctly, entering the time of adjournment, and confirming review by outside counsel. That last item applies only if the company's process requires it.

The pre-adoption note identifies the document as a draft for attorney review rather than adopted minutes. It gives its reason: once adopted, minutes are the official record of board action and carry legal consequences. A licensed attorney therefore reviews and edits them and takes professional responsibility before adoption.